**Q: My Sentry autofix setup worked before, and now sessions die with `mcp_authentication_failed_error`. What happened and how do I fix it?**

In the Sentry autofix quickstart from anthropics/claude-quickstarts, that error follows when Anthropic can no longer refresh the Sentry token held in the vault. The refresh stops working if someone revokes the grant in Sentry, if the Sentry session behind it lapses, or if Sentry rejects the refresh token. The next session fails with `mcp_authentication_failed_error`, and any webhook you have registered receives `vault_credential.refresh_failed`.

Sign in again with this command, which archives the old credential and stores a new one:

```bash
npm run sentry-login
```

One caveat: the same error can appear when an organization rejects user-bound OAuth tokens, and signing in again doesn't help there.